Noor built a chat application on the Agent SDK with a cancel button that calls `interrupt()`. After a customer cancels, the Claude Code mod loaded in the session tries to submit a prompt and receives `{ drop: 'the session was stopped and nobody has sent input since' }`.

In a `claude -p` run or an Agent SDK session, that reason means the run was interrupted, and the SDK's `interrupt()` is one way it happens. The refusal lasts until the next message from the user or the SDK application.

Nothing queues the call for the mod, so it should save the arguments and retry from a `turn.complete` hook. That event can also fire before new input, for the interrupted turn itself or a subagent's turn, and the call is then refused again, so keep the arguments for a later one. For calls other than `$.prompt.submit` and `$.command.run`, this handling requires Claude Code v2.1.304 or later.